**Upgrading a read-only repository to write access on a Claude Tag Bundle**

Suppose a Bundle's only entry is `acme/api` in its read-only list, and it now needs write access. Sending the write access list by itself fails, since a newly added entry can't cover a repository held in the list you left out. Both lists must travel together:

```json
{
  "repositories": ["acme/api"],
  "read_only_repositories": []
}
```

A move from write access to read-only needs both lists too. The request is Update Bundle Repositories in the Claude Tag API, which is in beta and serves Claude Enterprise organizations only.